**Delete External Key: empty 204 on success, right?**

No, you get HTTP 200 with a JSON body. When `DELETE /v1/organizations/external_keys/{external_key_id}` succeeds on the Claude API (beta organization API), the response has `type` set to `"external_key_deleted"` and `external_key_id` containing the ID of the External Key that was deleted:

```json
{
  "id": "ekey_01AbCdEfGhIjKlMnOpQrStUv",
  "external_key_id": "ekey_01AbCdEfGhIjKlMnOpQrStUv",
  "type": "external_key_deleted"
}
```

The `id` field repeats the same value but is deprecated, so read the deleted config's ID from `external_key_id`. You only get this response when no workspace references the config; otherwise the Claude API rejects the request.